# Briefing: Why the pitch-deck Skill Treats Raw PowerPoint XML with Caution

**Subject.** In the anthropics/financial-services repository, `plugins/agent-plugins/pitch-agent/skills/pitch-deck/reference/xml-reference.md` is the PowerPoint XML Reference for the Pitch Agent's pitch-deck skill. It supplies patterns in OOXML, PowerPoint's XML format, to consult and to use for targeted changes, not to construct whole elements.

**Coverage.** Its contents run through table implementation, arrow shapes, text boxes, shapes with fill, image insertion, connector lines and unit conversions. Sample colors such as `E67E22` and `D35400` stand in for a template's brand colors and need replacing.

**Risks.** Careless XML edits can corrupt a presentation. The format has interdependencies, including relationship files and content types, and invalid XML or missing relationships can corrupt the entire file. Shape IDs also have to be unique across each slide.

**Rules that follow.** Work happens on a backup copy, never on the original. Direct XML is never used to build a table from scratch, since relationship management is error-prone and will likely corrupt the file. It is also barred for initial shape creation, which risks ID collisions, and for anything python-pptx can do.

**Illustration.** The right arrow pattern shows where a shape's ID sits:

```xml
<p:sp>
  <p:nvSpPr>
    <p:cNvPr id="10" name="Arrow Right"/>
    <p:cNvSpPr/>
    <p:nvPr/>
  </p:nvSpPr>
  <p:spPr>
    <a:xfrm>
      <a:off x="3000000" y="2500000"/>
      <a:ext cx="500000" cy="300000"/>
    </a:xfrm>
    <a:prstGeom prst="rightArrow">
      <a:avLst/>
    </a:prstGeom>
    <a:solidFill>
      <a:srgbClr val="E67E22"/>
    </a:solidFill>
    <a:ln>
      <a:noFill/>
    </a:ln>
  </p:spPr>
</p:sp>
```

The `<p:cNvPr>` element carries the id and name. Within `<p:spPr>`, `<a:off>` sets position and `<a:ext>` sets size, both in length units called EMUs. `<a:prstGeom>` selects the geometry, `<a:solidFill>` the color, and `<a:noFill/>` inside `<a:ln>` removes the outline.